**When a research library keeps growing**

Halima is writing a history thesis and has been uploading papers and transcripts to a Claude project for months. She knows Claude has a context window limit, a cap on how much material it can take in as context, and she has started merging and trimming files by hand in case she gets too close.

On a paid Claude plan, that trimming is less pressing. When project knowledge, the content uploaded to a project, approaches the context window limit, Claude turns on RAG (retrieval augmented generation) mode, which expands the project's capacity. The switch is automatic.

The condition is the plan: this expansion applies to paid Claude plans. As a paying user, Halima keeps adding sources with the "+" button in the knowledge base on the right side of the project's main page.